**Q: How should placeholders look in a `/legal-response` template, and which parts get one?**

Placeholders are clear variable names in double braces. The Template Creation Guide of the legal-response skill, in Anthropic's Legal Productivity Plugin, gives these examples:

```
{{requester_name}}
{{response_deadline}}
{{matter_reference}}
```

To decide which parts need one, the guide's third step, defining variables, asks two questions. What changes with each use? Its examples are names, dates and specifics. What stays the same? Its examples are legal requirements and standard language. The content that changes becomes a variable, and the guide's drafting step then calls for placeholders for all variable content.